**MCP File Uploads Working Group: purpose**

The File Uploads Working Group is a Model Context Protocol (MCP) working group with one central job: to define how MCP tools and elicitation requests declare that they take a file as input. With such a declaration in place, an MCP host can show the user a native file picker and then pass the content of the chosen file to the server. The mandate covers both places where a file input can be declared, tools and elicitation requests.